A junior analyst named Tomás has finished interpreting a company's quarter and now faces a report with no visuals. He wonders how many to build and what they should show. Phase 3 (Chart Generation) of the earnings-analysis skill, from the earnings-reviewer plugin in Anthropic's financial-services repository, allots 1-2 hours and calls for 8-12 charts focused on quarterly trends and what's new.

The skill lists eight subjects: quarterly revenue progression, quarterly EPS (earnings per share) progression, quarterly margin trends, revenue by segment/geography, key operating metrics, a beat/miss summary comparing results with estimates, estimate revisions, and valuation charts. That emphasis on new information fits the audience, which is clients already familiar with the company. Chart specifications are in references/workflow.md.